**Hosting a sandbox or deploying an agent from C#**

A team that hosts its own sandbox for Claude Managed Agents, and wants helper code for it in C#, got both from the Anthropic C# SDK on 2026-05-19, in version 12.22.0. A team that needs Managed Agents deployments, or credentials of the environment variable kind, had to wait three more weeks: those two features landed on 2026-06-09 in version 12.29.0.